"Fix this bug," "implement this feature" and "help this person out" are the kinds of request Ramp wants people to give its agents: declarative prompts that state the goal and leave out instructions on method. CTO Rahul Sengottuvelu told Boris Cherny on Office Hours that Ramp does not want people directing the agent to work in a certain way. The default the company is focusing on, a single text box for saying what needs doing, is what he called the "iPhone experience."